**`match.audience` and the Okta authorization server's audience**

`audience` in the `match` block of an Anthropic federation rule should repeat the audience configured on the Okta custom authorization server. For Workload Identity Federation to the Claude API that value is `https://api.anthropic.com`, which Okta writes into the `aud` claim of issued access tokens. With the field pinned, Anthropic rejects tokens issued for a different audience.

```json
"match": {
  "subject_prefix": "0oa1b2c3d4e5f6g7h8i9",
  "audience": "https://api.anthropic.com"
}
```